**What follows `workflow_run.status_ended`**

`workflow_run.status_ended` closes a dynamic workflow run in Claude Managed Agents (beta). The server then sends the agent an ending notice, and the agent takes a turn in response. Clients never receive the notice as an event, though they do receive the events of that turn. The sequence changes when the run ended because the session was archived or terminated: no notice goes out, the agent gets no turn, and the event that comes in their place is `session.status_terminated`.